Bucket connection, step 3 of preparing to offer Enterprise Frontier Safeguards (EFS) on Claude Platform, has two methods. In the Claude Console, select **Organization** at the top of the Data retention page and follow **Connect storage** under **Storage destinations** with the cloud team. With the Admin API, follow the steps for customer-owned storage. Both methods also involve work in the company's cloud account.